Rampify, a Claude marketplace plugin for SEO and AI search visibility, supports both site-wide and single-page inspection. A user working in Claude can scan the site for SEO (search engine optimization) issues. The user can also pull every metric for one page in a single call, and those metrics include clicks, impressions and queries from Google Search Console.